**Q: Is there a cheap prompt tweak that improves Claude Sonnet 5.5's accuracy when it has to reason and answer through structured outputs? I'd rather not pay for `xhigh`.**

There is. With adaptive thinking on, put this line last in your system prompt:

```text
Think the problem through before you answer.
```

Claude Sonnet 5.5 then thinks before answering more often on JSON tasks that need a few steps, such as applying a rule or ranking items. The payoff depends on effort, the Claude API control for how much the model thinks. At `high`, accuracy comes close to the `xhigh` result and output tokens rise modestly. At `low` and `medium`, accuracy improves but stays short of `high`, and the token increase is bigger.